Hannah lays out research reports for publication, and she needs to know which graphic belongs on the front page of a new-coverage report so she can reserve space for it.

The chart list in the initiating-coverage skill, from Anthropic's financial-services repository, answers this directly. The front-page graphic is chart_01, Stock Price Performance, a line chart that shows the stock price over 12-24 months against a market index. It is the only chart in the Investment Summary group, and the skill says it is used on page 1 of the final report. The skill's chart index names the file `chart_01_stock_price_performance.png`. Task 4, where the chart is made, lists historical stock price data among its required external market data.